Elena supports a marketing agency whose staff use Claude to rewrite briefs and tidy up documents. She wants Claude to stop running terminal commands for them, and so far she has only asked people to write "don't run commands" in their messages.

An administrator setting does this in Claude Desktop on third-party platforms (3P). With Unified Claude, chats and longer agentic tasks share one **Claude** tab, and `disabledBuiltinTools` is among the settings that limit what Claude can do in a task. Elena adds the entry `"Bash"` to `disabledBuiltinTools`, and Claude no longer runs shell commands.

The entry reaches further than the Claude tab. Code is separate from Unified Claude, but the `"Bash"` entry applies in Code sessions as well. The agency's two web developers work in Code, so Elena checks with them before the setting reaches their devices.